**Writing a document with teammates and Claude at once**

Some documents need several authors working on them live, with Claude contributing too. For real-time writing shared among you, your team, and Claude, the format to ask for is Claude Docs. It sits beside Claude Design (visuals and mockups) and Claude Slides (presentations) among the shareable outputs of unified Claude, the experience that merges chat and Cowork. Pro, Max, and Ultra plans offer that experience, as do Team and Enterprise plans where **Chat and Cowork unified** is on.